On her first week, a junior front-end engineer installs the same Claude Code mod as the rest of her team. Everyone else sees its buttons in the chat panel inside VS Code, while her panel shows only the conversation. Running `claude` in a terminal does display the buttons.

The first thing to check is the version of the Claude Code VS Code extension. Its chat panel draws for mods starting with extension version 2.1.299, so anything older shows no mod drawings even though the mod's other hooks still run. She opens VS Code's Extensions view, finds the Claude Code extension, and reads its version. If it is below 2.1.299, she updates it from that same view. For sessions that don't fetch feature flags, such as those on Amazon Bedrock, she needs version 2.1.304 or later.